**Get Connector Request: top-level response fields**

Get Connector Request (`GET /v1/organizations/connector_requests/{directory_connector_id}`) is part of the Claude API's beta Connectors API for Claude Enterprise organizations. Its example 200 response is a JSON object with ten top-level fields: `blocked`, `connector_id`, `created_at`, `directory_connector`, `latest_requested_at`, `resolution_id`, `resolved_at`, `resolved_by`, `status` and `type`. `blocked` is a boolean, shown as `true`. The example gives `status` as `"approved"` and `type` as `"connector_request"`. Both `directory_connector` and `resolved_by` are nested objects.